Gustavo builds an internal dashboard in Rust for his research institute's Anthropic administrators. They ask him to break out spending on Claude Science and to show how many files people move through connectors.

Version 0.3.0 of the Anthropic SDK for Rust, released on 2026-12-18, covered both requests. It added Claude Science to the product filter of the usage and cost reports, and it added connector file upload and download counts to user analytics.

Three more changes in that release affect the rest of his tool. The Workspace setting `safeguards_storage` gained the value `none`, for zero data retention, so a page that lists Workspace settings may need to display it. The error code `schema_compilation_rate_limit_exceeded` was added. Five webhook events that were never sent were removed, so any handlers that Gustavo wrote for those events can go.